**Q: Offer letters always come out sounding so stiff when I write them! Does the `/draft-offer` command in Anthropic's HR plugin have any advice on making one feel friendlier?**

Its advice is to personalize the letter. The third tip in the skill says: "**Personalize** — Reference something from the interview process to make it warm." In practice, that could mean telling Claude about a topic the candidate discussed in an interview so the letter can mention it. The other two tips concern pay: include total compensation, and be specific about equity. The `/draft-offer` command drafts a complete offer letter for a new hire and is part of the `human-resources` plugin in Anthropic's `anthropics/knowledge-work-plugins` GitHub repository.